**Q: Our ticket router asks Claude for a queue name, nothing else. The old code allowed about ten output tokens. After changing models we get blank replies. What gives?**

Thinking is the likely cause. On the Claude API, thinking tokens count toward `max_tokens`, the cap on a single response, and many models think by default. If the model you moved to is one of them, a cap sized for the queue name alone can be used up while it thinks, and the response ends before any text appears.

Raise `max_tokens` to leave room for thinking, even though the visible answer is one word. The larger cap is not itself a cost, since billing follows the tokens generated. To bring that count down, try lower effort, which usually generates fewer tokens.